Losing months of work on code quality and comprehensiveness was the price one website-generation company found it would pay for using a different model to produce its designs. Those months of optimization had been done with Claude, on a platform built on Claude Sonnet 4 from day one. The engineers chose to go deeper with Claude instead of switching. The company, as described in Anthropic's customer case study, is Rocket (Rocket.new).